**Grouping tool latency by script**

*I want a dashboard of tool latency per script for our Claude Managed Agents sessions, which use async tools. I assume that each call's OpenTelemetry span hangs under the script that made it. Can I group by parent span?*

Grouping by parent gives you turns, not scripts. When the API runs a call, that call's span is a child of the turn span in which the call runs. A script has no span, so it can't be a parent.

Two details affect the dashboard. A turn span covers one period of the `running` status, so a turn that goes idle at `requires_action` has several spans that calls can sit under. Also, a call with no event has no span. Claude Managed Agents is in beta.